A pull request for a car rental company's on-call bot sorts failures from Claude Platform's Compliance API with regular expressions such as `Missing required scopes.*`. The reviewer asks what happens if that sentence changes. The concern is valid, since Compliance API messages might be reworded over time. They are stable enough to paste into the team's runbooks, but the parts covered by the API contract are the HTTP status code and the `error.type` value, and the bot should branch on those. The message serves to tell errors apart only for the few responses that share a status and type and carry no code in `error.details.error_code`. In Python, with a `requests` response:

```python
error_type = response.json()["error"]["type"]
if response.status_code == 403 and error_type == "permission_error":
    print("Check the key's scopes or key type")
```